**Kind `unrelated`, pattern `foreign_prefix`. Unrelated to what?**

Unrelated to the conversation you sent. A Claude API thinking block's signature records the conversation that produced it, and this preserved-thinking diagnosis means a block from a different conversation was replayed.

No pair diff exists to inspect, because the block's origin is another conversation and not an earlier version of this one. Examine your session keys and any multiplexed store that serves several sessions, and fix the keying.

Conversation length changes the label. `foreign_prefix` appears on long conversations. On a short one, the identical bug is reported as an ordinary `multiple` / `system_and_tools_changed`, so that result can also come from crossed sessions.